**`paused_reason.error` and `paused_reason.manual`**

`paused_reason.error` and `paused_reason.manual` are the two variants of `paused_reason`, the attribute that explains why a deployment is paused in the `anthropic_beta_deployment` data source of the Anthropic Terraform provider. They differ in what they contain. `paused_reason.error` has a nested attribute that is also named `error`, and it holds the failed run's error. `paused_reason.manual` lists no attributes of its own.

```text
paused_reason
  error
    error
  manual
```